**Briefing: Asana's decision to put AI agents inside the Work Graph**

"Agents you can coach: how Asana builds human-agent teams with Claude" appeared on claude.com on September 29, 2026. Aleksandra Todorova and Kristen Swanson wrote it from a conversation with Arnab Bose, Chief Product Officer at Asana. It was the third post in Anthropic's series on building human-agent teams. The first post covered what Anthropic had learned working with multiplayer AI, and the second covered how Slack turns workplace conversation into the context agents need.

**Background.** For years before it introduced AI agents, Asana iterated on ways to encode structure and accountability into how teams work together. The result was the Work Graph® model, which maps every task, project, goal, and conversation on a web of relationships, with defined owners, contributors, and dependencies.

**The design choice.** When Asana began building agents, it chose not to add new context structures for AI. Agents would instead operate within the Work Graph. They would have defined roles, be assigned tasks, read and write messages, and show up in activity feeds alongside human collaborators. Additional safeguards would govern what agents can access and share.

**What agents bring to that structure.** The article says agents can act on work once the structure is in place, and it points to three capabilities described in the first post of the series, "Building effective human agent teams":

1. persistent memory
2. their own credentials
3. shared context